When the head office of a craft brewery group changes login rules, each brewery's admin would like a notice in their own tool. The developer assumes that every setting change will show up under every brewery's key.

The Activity Feed of Claude's Compliance API copies just four security setting changes to linked organizations: `org_sso_toggled`, `org_domain_sso_enforcement_updated`, `org_connector_domain_guard_updated` and `org_compliance_api_settings_updated`. Each one is copied to every organization that the setting applies to, and a key restricted to one organization reads its copies. One case differs: if someone made the change on a particular brewery's settings page, that brewery has the original activity and no copy. The notice feature should watch for these four types and expect no copies of other setting changes. Changes from before December 2026 were not copied.